**Q: I've used Claude Code for a while, and my impression is that the Sosa Governor plugin is basically just a logger that records what happened. Is that right?**

No, logging is only one of four functions. The marketplace listing for Sosa Governor, a plugin that provides SOSA (Supervised, Orchestrated, Secured, Agents) governance for Claude Code, does say that it maintains audit logs. The listing also describes three other jobs. The plugin sorts MCP tool calls into classes according to their impact level, it enforces approval gates for actions that are high-impact, and it tracks token budgets. The approval gates in particular go beyond record keeping, because they are something the plugin enforces rather than merely writes down.